Subject lines and preview texts that are clear, honest, short and not cut off on a phone screen are the goal of one skill in MakeBox's Email Marketing for GoHighLevel plugin. A request for a better subject line, or for subject line ideas, is the kind of case it is meant for. The skill is called `improve-email-subject`.